# Enterprise Managed Auth for Claude connectors: an introduction

A Claude connector is backed by an MCP server, and in the interactive OAuth flow each user passes through a consent screen before connecting. Enterprise Managed Auth (EMA) removes that step for organizations. An administrator sets it up, and from then on Claude connects the organization's users to the connector automatically.

Claude's name for the feature is auto-connect. In the connector directory, a listing that is marked as supporting it carries the label **Auto-connect**. Two conditions limit where it appears. The feature is available on Claude Team and Enterprise plans, and Anthropic marks only Verified directory listings as supporting it.

## What replaces the consent screen

The mechanism rests on an identity assertion, which is a signed JSON Web Token (JWT). Claude presents the assertion to the connector's authorization server. That server validates the assertion and answers with an access token.

The MCP server sees nothing unusual in its incoming credentials. The bearer token that arrives is the same kind it would receive after the interactive OAuth flow. Accepting and validating the assertion is the authorization server's job.

## The specifications behind it

Two documents underlie the design:

- The [MCP enterprise managed authorization extension](https://modelcontextprotocol.io/extensions/auth/enterprise-managed-authorization) defines the flow.
- The [Identity Assertion JWT Authorization Grant (ID-JAG)](https://datatracker.ietf.org/doc/draft-ietf-oauth-identity-assertion-authz-grant/) is the basis for the identity assertion.